**Q: I tagged Claude Tag in a channel and an emoji showed up on my message almost immediately. What does that mean?**

The emoji is an acknowledgment. When you @-mention Claude Tag in a channel, it reacts to your message with an emoji within a few seconds to show that it picked the message up.

Your message goes to the channel's own session, which is the session Claude works from at the channel's top level. The reaction isn't the answer itself. Claude follows it by answering in a thread under your message or, when the request needs investigation, tools, or a longer exchange, by starting a working session in that thread.